**Q: I'm on Windows and want to run the Ruby MCP tutorial client. Can I paste the server path with ordinary single backslashes?**

Change it first. On Windows, the server path that you pass to the Ruby client from the Model Context Protocol (MCP) "Build an MCP client" tutorial should use either forward slashes or escaped backslashes, where each backslash is doubled. Both of these formats work:

```bash
bundle exec ruby client.rb C:/projects/mcp-server/weather.rb
bundle exec ruby client.rb C:\\projects\\mcp-server\\weather.rb
```

The two commands point at the same `weather.rb` server script, so pick whichever you prefer. If the client still has trouble with the path, confirm that it's correct and that the file ends in `.rb`, `.py` or `.js` to match the server's language.